**Call time limits at a glance**

Call time limits in Claude Managed Agents sessions with async tools (beta) depend on the tool and on what runs it.

| Call | Limit |
| --- | --- |
| `bash` | About 5 minutes |
| MCP tool | About 4 minutes, or about 5 if the MCP server keeps streaming its response |
| Other tool run by `EnvironmentWorker` or the session tool runner | 325 seconds, in the latest SDK version |
| Custom tool call answered by your code without either helper | No time limit of its own |